The Sessions page of the Claude Console (`platform.claude.com/sessions`) lists every Claude Managed Agents (beta) session in the workspace, with its status, agent, token usage, cost, creator and creation time. Its **Created by** column is the one that tells you who started each session, so check it whenever you need to know a session's origin.